Before switching his support chatbot to a different Claude model, Darnell wants to know which caps govern that model. His current script pulls the whole list and searches through it for the name.

One query parameter does the lookup. List Organization Rate Limits, the Claude API's beta organization endpoint `GET /v1/organizations/rate_limits`, accepts an optional `model` parameter that filters the result to the single entry containing that model. Full model names and aliases both work, so Darnell can use whichever form his configuration stores in `$MODEL`:

```bash
curl "https://api.anthropic.com/v1/organizations/rate_limits?model=$MODEL" \
    -H 'anthropic-version: 2026-10-21' \
    -H "Authorization: Bearer $ANTHROPIC_API_KEY"
```

His script must handle a 404. The endpoint returns it in two cases: the model is not found, or the model has no rate limits for this organization.